A consultant starts her day at a client's office, works in the Claude tab of Claude Desktop on 3P, then carries her laptop to a café without closing the app. New sessions there still try to go through the office proxy, although her laptop's settings now call for a direct connection.

This is how the app behaves. After it has once received a proxy for the inference endpoint, it keeps passing that proxy to new sessions as long as the OS or PAC (proxy auto-configuration) script answers with a direct connection, a SOCKS proxy, or nothing. `main.log` records a `Keeping system proxy` line when this happens. Quitting and reopening Claude Desktop clears the proxy.

Local Code sessions differ: when the answer is a direct connection, the app skips the old proxy if the endpoint accepts a connection and the proxy doesn't, unless a corporate launcher starts the session.